**Isn't compaction just another way of editing history? Why would Claude Fable 5.2 accept that but not my own cleanup function?**

What matters is where the change happens. Claude Fable 5.2 has preserved thinking, so when your application code rewrites an earlier tool result, the thinking blocks after it become invalid and a 400 error can follow. Server-side compaction on the Claude API doesn't count as rewriting a tool result, and neither does server-side context editing, which clears stale tool results. That makes server-side compaction the replacement for a hand-written prune on any model with preserved thinking. One caution remains: turns that you keep after a compaction's summary follow their own rules about when to send thinking back and when to remove it, and the request can still fail.